A log line that reports a Claude Managed Agents (beta) session's state next to its usage takes only one lookup. Fetch the session by its ID, wait for the promise, and print the two fields from the resulting object. With the `@anthropic-ai/sdk` TypeScript package, the lookup is `client.beta.sessions.retrieve`, and the fields are named `status` and `usage`.

```typescript
import Anthropic from "@anthropic-ai/sdk";

const client = new Anthropic();
const id = "sesn_011CZxAbc123Def456";
const session = await client.beta.sessions.retrieve(id);
console.log(session.status, session.usage);
```